The payment method selected at signup for a self-serve Claude Enterprise plan isn't permanent. A newly created organization, as opposed to one upgrading from a Team plan, has three options on creation: credit card, debit card, or ACH bank transfer. If it signs up with a debit card and later prefers to pay from its bank account by ACH, it can make that change whenever it likes. The switch is made in Organization settings > Billing, at claude.ai/admin-settings/billing.